# On-call runbook: a paused deployment blocks `ant apply`

**Scope.** This runbook covers deployments (resources that start agent sessions, for example on a cron schedule) that a repository manages with `ant apply`, the `ant` CLI command that syncs Claude API resources with files.

**What you see.** The plan closes with `This plan cannot be applied:` followed by a reason, and the command exits with `refusing to apply`. That outcome means that `ant apply` detected a managed resource being edited, archived or deleted somewhere other than the files, such as the Claude Console.

**1. Check whether the deployment was paused or unpaused.** Either action counts as an outside edit. No person has to be involved: an automatic pause after a failed run has the same effect.

**2. Check the CLI version.** Some older versions mistake the `async_tools` field in the deployment response for an edit and refuse a deployment that nobody touched. Updating to version 2.18.0 or later removes that false alarm. Those versions still refuse a deployment whose pause state changed since its last apply, including a pause that the server made after a failure.

**3. Look for other changes.** `--force` overwrites outside edits and creates replacements for resources that were archived or deleted. It doesn't limit itself to the pause, so confirm first that no teammate changed anything else on your resources.

**4. Force this one run.**

```bash
ant apply --force
```

Use the flag for this apply only, and repeat step 3 the next time a refusal appears.

**5. Handle the pause separately.** A forced apply doesn't unpause the deployment, so a paused deployment is still paused when the command finishes.